Clicks from AI Overviews, AI Mode and Discover, which the plugin's listing groups as Google's generative AI features, can be viewed from Claude beside ordinary Google Search Console numbers. Those numbers are clicks, impressions, click-through rate (CTR) and position, broken out by query and page, with branded and non-branded queries visible too. The Claude marketplace listing that makes these claims belongs to the Windsor.ai for Organic Traffic plugin.